**The 1.1 multiplier on token prices in the Claude Agent SDK**

Some responses are estimated at 1.1 times the list price of their tokens in the Claude Agent SDK, while per-request charges like web search stay unchanged. This is the SDK modeling data residency pricing, a billing rule that it accounts for in its local estimates (`total_cost_usd` and `costUSD`). The minimum versions are v0.3.239 for the TypeScript Agent SDK and v0.2.144 for the Python Agent SDK. The multiplier is triggered per response, whenever that response's `usage` reports `inference_geo: "us"`.